**Identifiers that begin with `capp_`**

A string beginning with `capp_` identifies a Claude Tag Bundle in the Claude API's beta Update Bundle Plugins method. To say which Bundle's Plugin list should be replaced, the caller places that string in the URL, not in the request body:

```
POST /v1/organizations/claude_tag/bundles/capp_011CZkZjLP1cWxj5EtMmdgbq/plugins
```

This URL segment is the path parameter called `bundle_id`. Plugins that the request adds use another prefix, `plugin_`.